**Two snippets, two calling styles: which matches my SDK?**

*Puzzled asker:* An old project of mine calls Claude from PHP with one big array, while a colleague's code uses `model:` and `messages:` directly. Are these just personal preferences in the Anthropic PHP SDK?

*Answer:* The difference comes from the SDK version. Releases through v0.4.0 took everything in a single `$params` array. Your colleague's style, with named arguments, needs v0.5.0 or later:

```php
$stream = $client->messages->createStream(
    model: 'claude-opus-5-6',
    maxTokens: 64000,
    messages: [['role' => 'user', 'content' => 'Write a haiku']],
);
```

Running that on v0.4.0 or earlier throws `Unknown named parameter $model`. To bring the old project up to date, run `composer require "anthropic-ai/sdk"`.